Adding `model` to a Claude Platform report grouped by project changes which grouping limits apply, but adding `token_type` or `cost_type` doesn't. In the Usage and Cost Analytics API's project reporting beta (`analytics-usage-cost-2026-08-24`), those two fields are exempt, along with `claude_project_id` and project tags. Everything else in `group_by` is treated as another dimension.

```text
No other dimension:  group_by[]=claude_project_id&group_by[]=token_type
One other dimension: group_by[]=claude_project_id&group_by[]=model
```